# Case study: moving an established agent onto Claude Managed Agents without renaming it

A travel-software company had offered an itinerary assistant called Waypoint for some time. When the team rebuilt it on Claude Managed Agents, which is in beta, the product lead asked whether the familiar name would survive the move.

**The first option: say nothing about Claude.** Partners that integrate Managed Agents are free to leave Claude branding out. Waypoint could have kept every screen as it was, since the rules about wording govern products that reference Claude.

**The second option: keep the name and add credit.** The company decided that it wanted customers to know what the assistant ran on. For a partner that has an existing agent name, the allowed pattern is "{YourAgentName} Powered by Claude". Filling in the placeholder produced "Waypoint Powered by Claude", which went onto the assistant's welcome screen.

**What stayed untouched.** The logo, the color scheme, and the layout remained Waypoint's own. That choice follows from a broader expectation: a partner's product should maintain its own branding and should not appear to be Claude Code, Claude Cowork, or any other Anthropic product. A traveler opening the app ought to recognize it as the travel company's software.

**The open question.** A marketer later proposed a banner that placed the word Claude above the Waypoint name in much larger type. The team could not tell whether that arrangement might make the app look like something Anthropic had published. Questions about branding compliance go to the Anthropic sales team, so the product lead sent the mockup and the question through https://www.anthropic.com/contact-sales and held the banner back in the meantime.